Luca's team formats its code with Prettier, and he wants each file cleaned up right after Claude Code changes it, with nobody typing a command.

A `PostToolUse` hook does the job. Hooks are commands that Claude Code runs at set lifecycle points, and `PostToolUse` runs after a tool call completes. Luca adds this to `.claude/settings.json`; the command needs `jq`:

```json
{
  "hooks": {
    "PostToolUse": [
      {
        "matcher": "Edit|Write",
        "hooks": [
          {
            "type": "command",
            "command": "file=$(jq -r '.tool_input.file_path') && npx prettier --write -- \"$file\""
          }
        ]
      }
    ]
  }
}
```

The matcher `"Edit|Write"` makes the hook fire after Claude uses the Edit or Write tool. The command uses `jq` to read `.tool_input.file_path` and passes that path to `npx prettier --write`. Luca tests it by asking Claude to edit a file and checking that the file was reformatted.